To fix a harness that breaks preserved thinking on the Claude API (the check that ties each `thinking` block to the system prompt, tools and messages before it, on models including Claude Fable 5.2), a developer needs the exact spot where two consecutive requests diverge. The Python script `prefix_diff.py` supplies that spot on a mismatch, naming the location and the first changed character in what is called the attribution line. It quotes conversation content, so keep it private.

```text
system[0] changed at char 53: "... Be concise." -> "... Be concise. Current time: 2026-09-02T15:04:05Z."
```